A developer at a furniture retailer is filling in a vendor form for a product-description writer, and one field asks who operates the service and how it is billed. The company hasn't picked a cloud yet, so she needs both possible answers.

Cloud access to Claude comes with one of two billing arrangements. Amazon Bedrock and Claude Models on Google Cloud (Google managed) are partner-operated platforms, and there the cloud provider invoices you. Claude Platform on AWS, Claude Models on Google Cloud (Anthropic managed), and Claude in Microsoft Foundry are operated by Anthropic and billed through a marketplace.

The cloud's name alone doesn't settle the form. AWS has an offering in each group, and so does Google Cloud, so she should write down the full product name first and then the arrangement that goes with it.